**Phase sequencing: usual behavior versus guarantee**

Phases, the named stages of a workflow run in Claude Managed Agents (beta), execute one at a time, follow the order of the `phases` list from `workflow_run.created`, and run at most once each. The API doesn't guarantee any of this. Clients should cope with several phases open together, an unlisted phase, and a listed phase that never starts, even when the run completes. One rule holds: each started phase ends before `workflow_run.status_ended`.